**Claude Tag API planning considerations**

The Claude Tag API, a beta for Claude Enterprise organizations that configures Claude in Slack, has three points to plan for:

1. **Keys:** An Enterprise Admin API key is the organization's and works on after its creator leaves, so it is never shared or committed.
2. **Shared settings:** People can alter the same values in claude.ai or Slack, and the later change wins. Claude Tag read-only mode stops most manual changes.
3. **Removal:** Removing a channel deletes its sessions and memory, with no way back.